**Applying to Anthropic directly: effects on the list, marks and status**

Applying to Anthropic directly is a route by which a platform's customers seek Enterprise Frontier Safeguards (EFS) on Claude Platform. With this route, the platform gets no eligibility list and marks no customers. A 404 error on the newest list version and a 403 error on a mark are therefore expected. The customer has no mark, and their status in `programs.efs` can be empty until Anthropic approves them. Re-read the individual user profile without `user-profiles-` betas, and if the status stays empty, ask the customer where their application stands.